**Q: When people say Managed Agents isn't ZDR or HIPAA eligible, which URL paths are they talking about exactly?**

Three endpoints fall under the data-handling terms of Claude Managed Agents, which is in beta:

- `/v1/agents`
- `/v1/sessions`
- `/v1/environments`

For all three, the terms read the same. They are not eligible for HIPAA, a status that spans every Managed Agents sub-feature. They are also not eligible for zero data retention (ZDR), apart from self-hosted Managed Agents under Legacy ZDR. In practice, the environment endpoint that holds your sandbox configuration is in scope just as the session endpoint is. Keep in mind that sessions are stateful resources, so a transcript persists until you delete it.